**User joins while the agent is mid-reply**

*In my Claude Managed Agents app, someone can open a session page while the model is already generating. The page connects with previews enabled. Shouldn't it pick up the text from that point onward?*

It won't for that reply. Event deltas are the beta live preview of response text, and a connection opened after a model request has started receives none of them for the in-flight event. The page gets the text as a buffered `agent.message`, emitted once the model request completes. When your client is the one sending the message, open the stream first. In the Python SDK:

```python
with client.beta.sessions.events.stream(
    session.id, event_deltas=["agent.message"]
) as stream:
    client.beta.sessions.events.send(
        session.id,
        events=[
            {
                "type": "user.message",
                "content": [{"type": "text", "text": "List the open tasks."}],
            },
        ],
    )
```